An invoice-reconciliation job hangs until morning: the session hit its spending limit, and the Python script sat reading events. The script follows dynamic workflow runs (jobs the agent starts for work with many pieces) in Claude Managed Agents (beta). Its loop stops at `session.status_idle` only for `end_turn` with no open runs and waits at every other idle, so the developer has to handle `budget_reached` and `retries_exhausted` in that branch. `open_runs` holds the IDs of unfinished runs, and both handlers below are the developer's own functions.

```python
match event.type:
    case "session.status_idle":
        if not open_runs and event.stop_reason.type == "end_turn":
            break
        if event.stop_reason.type == "budget_reached":
            handle_budget()
        elif event.stop_reason.type == "retries_exhausted":
            handle_failed_turn()
```

A run that ends during a budget pause gets the agent's turn only once the budget is raised or removed. `retries_exhausted` means the agent gave up on an error, which doesn't count as done.